**Q: We have a lot of aging applications and little documentation. Which Code Modernization commands tell us what we're dealing with, and can they compare systems?**

Two commands in the Code Modernization plugin for Claude Code cover this. `modernize-assess <name>` looks at one system and reports its inventory, complexity, debt and security, along with a recommended pattern. `modernize-map <name>` shows the structure as an interactive map of dependencies, data flow, entry points and business flows. In both, `<name>` is the short label you gave the system.

For a comparison across applications, use the portfolio form:

```
assess --portfolio <parent-dir>
```

It surveys many systems and ranks them on one page.